**I've never written a database query in my life. Am I right that I can just type a normal question to Crunchbase MCP?**

Yes. Crunchbase MCP, Crunchbase's listing in the Claude marketplace for private market data, takes questions in plain English and calls for no code and no technical training. Crunchbase says that it works out the filters, fields and connections that you might not have known to ask for, and that it then returns a complete, sourced answer. The company draws a contrast with other servers of the same kind, claiming that "Most other MCP servers only offer raw search and list data." That comparison is Crunchbase's own claim about its competitors.